A partner at a small firm handles supplier contracts, acquisitions and workplace disputes for different clients. He has installed a plugin for each kind of work and asks how to manage the workspaces for his various matters.

In Anthropic's Claude for Legal, the commercial-legal, corporate-legal and employment-legal plugins each include a command for this, backed by a skill named matter-workspace:

```
/commercial-legal:matter-workspace
/corporate-legal:matter-workspace
/employment-legal:matter-workspace
```

All three carry the same description: "Manage matter workspaces (practice-level)". The command name is identical across the plugins and only the prefix changes. For contract work he uses the commercial-legal version, for deals the corporate-legal one, and for employment matters the employment-legal one.